New customers of a beekeeping hive-log service can now create accounts straight from Claude, and the developer wants to see what a stranger would see. Her everyday account already has the connector, so it won't do.

The feature is sign-up from your connector, part of signing in with Claude, which is in beta. Once Anthropic turns it on, she can test from the public listing. The Claude account must be on a Free, Pro, Max, or Ultra plan, without the connector and without an account in the hive-log service. Her browser must not be logged in to that service.

She adds the connector from the listing, clicks **Continue with Claude** in Claude's dialog box, and completes the connection. The expected result is the same set of pages that appeared on the connector's test page on claude.ai.